**Q: Users click my Zoom Team Chat bot's buttons and my server's webhook never fires. Where do I start?**

Start with the four-item checklist in the Team Chat troubleshooting guide of the Zoom plugin for Claude, which is in Anthropic's knowledge-work-plugins repository. Check that your webhook handler has a case for `interactive_message_actions`. Confirm that the Bot Endpoint URL is configured correctly. Make sure the server responds with status 200. Lastly, verify that webhook signature verification is passing. The guide lists all four under "Button clicks not triggering webhooks".